To resume a cut-off reply on Claude Haiku 5.5, send a user message such as "Your previous response was interrupted and ended with `[previous_response]`. Continue from where you left off." The user turn is also where reminders of context belong. A system prompt asking for direct answers removes preambles, while structured outputs control format and tools with enum fields handle classification. Each technique stands in for one use of assistant prefill, the trailing assistant turn that Claude Haiku 5.5 does not accept.